**Is MCPServerName just a display label?**

*Code review question on our Claude API integration in Go. A teammate set `Name: "tickets"` on the MCP server definition and `MCPServerName: "ticket-tools"` on the toolset, saying the second one is only a friendly label. Should I approve it?*

Ask for a change, because the two strings have to be identical. In the MCP connector (beta), `MCPServerName` on `anthropic.BetaMCPToolsetParam` is how the toolset names the server declared in `MCPServers`, so it must repeat the `Name` given in `anthropic.BetaRequestMCPServerURLDefinitionParam`. A matching pair inside `anthropic.BetaMessageNewParams` looks like this:

```go
MCPServers: []anthropic.BetaRequestMCPServerURLDefinitionParam{
    {URL: "https://mcp.example.com/mcp", Name: "my-server"},
},
Tools: []anthropic.BetaToolUnionParam{
    {OfMCPToolset: &anthropic.BetaMCPToolsetParam{MCPServerName: "my-server"}},
},
```

A single Go constant used in both places keeps them aligned. The request goes through `client.Beta.Messages.New` with `anthropic.AnthropicBetaMCPClient2025_11_20` in `Betas`.